Twice this week Jonas pushed his Claude plugin to the team repository and then noticed a mistake in its files. His workaround is rereading everything by eye before each push, which is slow and still misses things.

Claude Code, Anthropic's command-line coding tool, has a check for this moment. A plugin is a folder with a manifest and components such as skills, commands, and agents, and this command checks both the manifest and the component files:

```bash
claude plugin validate
```

Jonas runs it in his terminal before he pushes. It requires Claude Code, so he installs that first if it isn't on his machine. Validation covers the files themselves, and trying the plugin in Claude remains a separate step to complete before publishing.